# Briefing for Claude apps gateway operators: Claude Code 2.1.274

**Scope.** This briefing covers what Claude Code 2.1.274 changed in the Claude apps gateway's database handling, capacity reporting and telemetry.

**Boot.** The gateway connects to a Postgres database when it starts. As of this release it tries that first connection up to three times before exiting, so a database that becomes reachable a few seconds late no longer fails the boot.

**Timeout.** The Postgres connect timeout defaults to 5 seconds. A new gateway config setting, `store.connect_timeout_seconds`, lengthens it. When the database is unreachable, the boot error now points to `store.postgres_url` and to the configured timeout.

**Upstream limit.** Each gateway replica sends at most 256 requests upstream at once. The release added a startup log line that shows this limit, and a warning that appears when a replica has more requests open than the 256 it is sending.

**Spend-limit check.** The check previously took four database round trips and now takes one. The stated effect is that fewer checks time out on a busy gateway.

**Telemetry.** The telemetry that Claude Desktop and Cowork send through the gateway gained `enduser.sub`, which holds the subject from the identity provider (IdP).

**Where operator action may apply.** Of these changes, `store.connect_timeout_seconds` is the one an operator sets, and it is relevant when 5 seconds is too short for the Postgres connection.